**Where to find worked examples of code execution and web search in the Console**

Someone new to code execution or web search on the Claude API can start from a template in the Claude Console, run it, and read the complete SDK request along with the API's response. Every Messages API parameter is supported there, so the experiment is not limited to a subset of settings. The tool is called playground. It was known as Workbench until August 18, 2026, and its address is https://platform.claude.com/playground.